**Why is "Read only" having no effect on some Claude Desktop workspace folders?**

*Marked a user's home folder read only in Organization settings. Seems ignored. Same for a Windows box over SSH. Bug?*

Both cases are known limits of the workspace folder control, a beta that Enterprise plan owners manage in Organization settings > Capabilities for Claude Desktop 4.29.0 or later. The "Read only" mark is ignored on any folder that holds Claude Desktop's own data, and a home folder is an example of one. The mark also doesn't apply over SSH to Windows. Where it does take effect, it stops only Claude's file tools from changing files; commands, MCP servers and hooks in the Code tab can still write there.